**Getting related Salesforce records without SOQL**

Fetching a record's children, or its parent, from Salesforce can be done without writing a SOQL query. Appending the relationship name to the record's own URL is enough. Child relationship names are usually plural, such as `Contacts` on `Account`, and are found in `childRelationships[].relationshipName` of the parent's describe output.

```
GET /sobjects/Account/{id}/Contacts
```

The general form is `GET /sobjects/{type}/{id}/{relationshipName}`, which the Salesforce plugin's API reference in Anthropic's claude-tag-plugins repository describes as traversing a relationship.